`<example 2>` is the business-hours sample in `EXAMPLES`, the string of demonstration conversations in Anthropic's Python Acme Insurance chatbot for the Claude API. The customer asks, "Hi, what are your business hours?" The assistant answers "Monday to Friday, 9 AM to 5 PM EST," which matches the hours in the prompt's static context, its fixed company information. The reply invites the customer to reach out during those times and ends with "How else can I assist you today?"